**Q: I use `--transform` in `ant` to pull fields from good responses. Is there anything similar for when a call fails and I only want the message?**

Yes. The Anthropic CLI shapes errors the same way it shapes successful Claude API responses, through the `--transform-error` flag. Where `--transform` picks fields out of a success response, `--transform-error` picks them out of the error.

You can try it by asking the beta Managed Agents command for an agent ID that doesn't exist:

```sh
ant beta:agents retrieve --agent-id bogus --transform-error error.message -r
```

The path `error.message` with `-r` extracts the error message. Where it prints depends on your version: from `ant` 2.17.0 the message goes to stderr, and earlier versions wrote it to stdout.